**I figured the SDK would serialize my weather object for me. Can a Claude tool runner tool hand back raw JSON data?**

Serialize it yourself. A tool for the beta tool runner in Anthropic's SDKs returns a string or content blocks (text, image or document), depending on the SDK's tool signature, so structured data must be encoded as a string first. In Python, after `import json`:

```python
return json.dumps({"temperature": "20°C", "condition": "Sunny"})
```

In TypeScript:

```typescript
return JSON.stringify({ temperature: "20°C", condition: "Sunny" });
```

Numbers follow the same rule: write `return str(a + b)` in Python or `return String(input.a + input.b)` in TypeScript. Whichever language you use, the string you return becomes a single text content block in the tool's result.